**How do I see all the versions of a Managed Agents agent in Python?**

Use the versions list call in the Anthropic Python SDK, passing the agent's ID:

```python
versions = client.beta.agents.versions.list(AGENT_ID)
```

It returns every version of that agent. An agent starts at version 1 when you call `client.beta.agents.create`, and each `client.beta.agents.update` adds a new immutable version under the same ID. Older versions remain on the server after newer ones ship, and a version you rolled back from remains too. The version number is what you pass in the `agent` argument of `client.beta.sessions.create` to pin a session or to roll back.